Updating one event on a Zoom calendar requires both the calendar ID and the event ID in the path, and the method is PATCH:

```
PATCH /calendars/{calId}/events/{eventId}
```

Zoom's Calendar API calls this `Patchevent`. GET on that path reads the event (`Getevent`), while DELETE removes it from the calendar (`Deleteevent`). Without the event ID, `/calendars/{calId}/events` takes POST to insert a new event (`Insertevent`) and GET to list events (`Listevent`). These operation IDs appear under the events tag in the Zoom plugin's Calendar reference in anthropics/knowledge-work-plugins.